**Values in the Get Skill example response**

The example 200 response of Get Skill (`GET /v1/skills/{skill_id}`, a beta endpoint of the Claude API) shows what several values look like:

```json
{
  "id": "skill_01JAbcdefghijklmnopqrstuvw",
  "created_at": "2024-10-30T23:58:27.427722Z",
  "source": {
    "type": "custom"
  },
  "type": "skill",
  "updated_at": "2024-10-30T23:58:27.427722Z"
}
```

This excerpt omits `display_name` and `latest_version_id`. The top-level `type` is `"skill"`, `source` is an object with its own `type` of `"custom"`, and the two `_at` fields are timestamps. The ID is only a sample, since ID format and length may change over time.